To chart which tools its estimators use through Claude, a landscaping company loads records into a table, and the import rejects rows with missing keys. The developer had assumed blanks would arrive as `null`.

These records come from Inference hooks (Claude Enterprise organizations only). In a tool call frame, where Anthropic asks for a verdict on Claude's tool calls, every `tool_use` block has a `tool_info` object with up to five fields:

- `type`: every tool
- `tool_type`: every platform tool and some client tools
- `toolset_name`: some tools
- `origin`: some third-party tools
- `verified_origin`: every tool that has `origin`

A field that is unknown or doesn't apply is omitted, never `null`, so `{"type": "client"}` is a complete value. In Python, `info.get("origin")` handles the absence. The chart's labels need care as well: `tool_info` says who runs or provides a tool, not what that tool can reach.